**Why is my environment variable empty inside the setup script?**

*I defined it in my Claude Code cloud environment's settings, so surely the script should see it?*

The cause is the order of events. A setup script, the Bash script that runs when a new cloud session starts, executes before the session sets the environment's environment variables. At that point your variable doesn't exist yet. Any value the script needs must be set in the script itself, for example by assigning it near the top.

If the value is an API key or token, don't jump straight to writing it into the script. First check whether you can use a network secret, a credential stored in the environment for the host that the command calls.